Conversation identity is a weak signal on upload requests in Inference hooks, a Claude Enterprise feature. A file frame (file checks, beta) repeats whatever identifier the app supplied, or `null` when no session exists, with no proof that the conversation is real or the member's; rules shouldn't be based on it. Between a prompt frame and its tool call frame the same value, where set, matches, while each has its own opaque `request_id`. The field in question is `session_id`.